**Q: Once the claude-for-legal policy-starter skill finishes our AI policy, I can post it on the intranet, can't I?**

Not yet. The skill, part of Anthropic's ai-governance-legal plugin, heads its output with this line:

```
DRAFT FOR INTERNAL LEGAL REVIEW — NOT FOR DISTRIBUTION
```

The header goes on to state that the draft is not for adoption, distribution, posting or reliance until it has been reviewed, adapted and approved. The approver is an attorney, GC, managing partner or executive committee, as set out in the governance team section of the practice profile, which is the plugin's configuration file for your team. The body is also unfinished by design: every choice point carries a `[review]` flag, marking a spot where the skill presents options and the user has to decide.